A colleague told Devendra, an on-call engineer at a media startup, that a new cloud key configuration was added to their Anthropic organization this morning. He wants to confirm it quickly, and his first idea is a script that downloads every record and sorts the lot by date.

He can skip the sorting. The Claude API's beta List External Keys endpoint, `GET /v1/organizations/external_keys`, returns the organization's external key configs ordered by creation time, with the newest first. The most recently created config is therefore the first item of `data` on the first page, and older ones follow.

```bash
curl "https://api.anthropic.com/v1/organizations/external_keys?limit=1" \
    -H 'anthropic-version: 2026-10-21' \
    -H "Authorization: Bearer $ANTHROPIC_API_KEY"
```

With `limit=1`, Devendra gets only that latest config. The order follows creation time, so the oldest configs sit at the end of the last page.